An inventory report at a language-tutoring marketplace came up short. The developer had used `curl` to list items from one of the Claude API's list endpoints, and she noticed only later that her script had captured the first page of results and stopped. She began sketching a shell loop that would keep requesting pages until none were left.

That loop isn't needed with `ant`, Anthropic's command-line tool for the Claude API. Pagination is the splitting of a long list across several responses, and `ant` paginates list endpoints automatically. Since the CLI exposes every API resource as a subcommand, she can replace the `curl` call with the matching `ant` subcommand and let the tool move through the pages. Automatic pagination is among the advantages `ant` has over `curl`, alongside typed flags for request bodies and the built-in `--transform` query for extracting response fields.